**Briefing: the two places Claude appears at Vapi**

**The company.** Vapi, the subject of a Claude customer case study, is a software startup based in North America. Enterprises use its platform to build, deploy and manage AI voice agents that take real customer calls with no human on the line. Built API-native, it offers more than a dozen configuration points, among them audio ingestion, endpointing, tool-call structure and fallback logic.

**First role: inside Composer.** Composer is Vapi's assistant for building and configuring voice agents through natural conversation. Here Vapi itself picked the model. It used feature flags to split live traffic in production experiments that covered Claude Opus, Sonnet and Haiku as well as other providers' models, and it measured tool success rate, error classes and user-level outcomes. Three criteria ranked highest: function-calling reliability, output consistency under tool orchestration, and latency. Cost came into play after those were met.

In Composer, Claude provides the intelligence layer and nothing more of the stack. The architecture, the observability and the logic for falling back between the direct Anthropic API and Amazon Bedrock are the work of Vapi's own team.

**Second role: inside customers' voice agents.** Apart from Composer, a customer building on Vapi can choose Claude Sonnet or Opus to power the intelligence layer of its agent. Access is available via the direct Anthropic API or via Amazon Bedrock. According to the case study, Claude is among the most heavily used models across Vapi's enterprise customer base.

**Products and partner.** The case study lists Claude Platform, the Claude Agent SDK and Claude Code as the products Vapi uses, with AWS as partner.